The error gives no hint at all: a shell-based health check for a parking-garage assistant gets its signature rejected by Claude Platform on AWS, and the on-call engineer can't tell why. Two values in the signing setup are worth checking first.

cURL signs requests with AWS SigV4 through the `--aws-sigv4` option, whose value has the form `aws:amz:<region>:<service>`. For Claude Platform on AWS, the service name is `aws-external-anthropic`, and the region must be the same one that appears in the endpoint URL. For the host `aws-external-anthropic.us-east-2.api.aws`, the option reads:

```bash
--aws-sigv4 "aws:amz:us-east-2:aws-external-anthropic"
```

A wrong service name and a mismatched region both produce the same generic signature-rejection error with no specific diagnostic, so the engineer has to compare both values directly.